**Q: Zoom Video SDK, Linux. `sendCommand()` returns error 2. Why?**

A: The Zoom plugin's command channel example traces error code 2, `Internal_Error`, to calling the SDK from a background thread. On Linux, SDK calls such as `getCmdChannel()` and `sendCommand()` have to run on the GLib main thread, so a direct call from a `std::thread` fails. The fix is to queue the call with `g_idle_add()`, which schedules it on the GLib main thread. The example wraps this in a helper, where `SendCmdContext` holds the SDK pointer and the message, and `sendCommandOnMainThread` performs the actual `sendCommand()` call:

```cpp
void CommandHandler::SendToAllFromBackground(const std::string& command) {
    // Thread-safe: g_idle_add queues work onto the GLib main loop
    auto* ctx = new SendCmdContext{m_sdk, command};
    g_idle_add(sendCommandOnMainThread, ctx);
}
```